Trust comes first when someone wants to extend Claude with an internet-hosted service. The user confirms that the server is authentic, and if its source is not one they trust, they do not connect to it. This rule holds every time for remote Model Context Protocol (MCP) servers, the internet-hosted servers that Claude reaches through Custom Connectors in Claude Desktop or the browser. Verification happens ahead of the connection, not after Claude has already been linked to the server.